**Reference card: everyday commands for a Claude bash tool session**

With the bash tool (`bash_20250124`) in a Messages API request, Claude asks for shell commands and your application runs them in its own persistent bash process. The commands below are common patterns, grouped by kind of work.

| Kind of work | Goal | Command |
| --- | --- | --- |
| Development | Run tests | `pytest && coverage report` |
| Development | Build a project | `npm install && npm run build` |
| Development | Commit with Git | `git status && git add . && git commit -m "message"` |
| Files | Process data | `wc -l *.csv && ls -lh *.csv` |
| Files | Create a backup | `tar -czf backup.tar.gz ./data` |
| System | Check resources | `df -h && free -m` |
| System | Set up the environment | `export PATH=$PATH:/new/path && echo $PATH` |

Two more patterns use pipes, one for searching files and one for managing processes:

```bash
find . -name "*.py" | xargs grep "pattern"
ps aux | grep python
```

**A second use for Git.** In a long-running agent workflow, Git can act as a checkpoint-and-recovery mechanism as well as ordinary version control.

**What stays off the card.** Interactive programs do not work in the session. That rules out `vim`, `less`, password prompts and any other command that waits on stdin. GUI applications are also out, because the session offers a command line only. Note that the Git pattern supplies its commit message inline with `-m`.

**Before running any of these.** Treat each requested command as untrusted input. Validate it against an allowlist rather than a blocklist, and run the session in an isolated environment such as a container.